**Who owns a request made in a Slack channel**

A person who asks `@Claude` for something in a Slack channel doesn't own the resulting work individually; the channel does. Users of the earlier Claude in Slack notice this change once their organization switches versions, because the old app acted as the requesting person and used that person's connectors. The channel-owned model comes with Claude Tag, which keeps one persistent session per thread, shared with the channel. In one-to-one direct messages nothing changes, since those continue on each user's claude.ai account.